A commercial cleaning owner has twelve leads, three of which list only a phone number. She says, "Write all 12," and half expects Claude to work out likely addresses from the company names so the batch is finished.

Under the outreach-composer skill in Anthropic's Small Business plugin, Claude is told not to. The gotchas file states the rule directly: "Never draft an email for a contact with no email address, and never guess one to make the batch look complete."

Two reasons support it. An email written for someone with no address can never be sent, so the draft is useless. Inventing an address, or guessing one from a naming pattern, is how a sending domain (the part of the owner's email address after the @) gets flagged. Claude is to tell her that three contacts have a phone number and no email, and that it isn't drafting email for them.